Three welds failed this month, two of them on the night shift, and a production supervisor is ready to blame the welder who was on duty.

Anthropic's Claude for Manufacturing plugin includes a skill, `root-cause-capa`, that checks in code whether failures cluster by lot, shift, operator, machine or tool change, and it gives two warnings that apply here. The first concerns small numbers. The skill's own example matches the supervisor's: three failures split two-to-one is not a pattern, and Claude is told to say that plainly.

The second concerns people. When failures do cluster by operator, the skill tells Claude to "name the pattern, not the person." Its reason is that an investigation that terminates on an individual has usually stopped one question early. Even with far more failures on one operator's jobs, the output would describe the pattern without naming the welder.